A newly hired operations analyst, Dev, has been told that his company uses several Anthropic tools, and he has a quiet week to learn the basics. He wants to know how many hours to block out.

The "Start your journey" group in Claude Academy lists five courses, and every one of them has 1 quiz and a completion badge:

- Claude 101: 13 lessons, 2.5 hr
- Claude Code 101: 12 lessons, 1.5 hr
- Introduction to Claude Cowork: 14 lessons, 2.5 hr
- Introduction to Claude Tag: 11 lessons, 2.5 hr
- Claude Platform 101: 13 lessons, 1.5 hr

Added together, the listed durations come to 10.5 hours. If Dev has only a short afternoon, Claude Code 101 and Claude Platform 101 are the two quickest at 1.5 hr each. All five are found at academy.claude.com/courses.